**What do I put in the auth header for Claude token counting on Google Cloud (Anthropic managed)? My Anthropic key?**

The example request uses a Google access token obtained from the `gcloud` command-line tool. It goes in as a bearer token on the beta count_tokens call:

```bash
-H "Authorization: Bearer $(gcloud auth application-default print-access-token)"
```

Your shell runs `gcloud auth application-default print-access-token` first and substitutes the printed token into the header, which is why the value sits in double quotes. The `Authorization: Bearer` form matches the direct Claude API example at `api.anthropic.com`, but that one passes `$ANTHROPIC_API_KEY`, whereas the request to `claude.googleapis.com` passes the token from `gcloud`.